Confident that her Claude storage bucket is locked against deletion, an engineer at a parking-app company starts cutting its blocks out of a Terraform file so that Terraform will forget it. That edit would backfire. In the setup for Enterprise Frontier Safeguards (EFS), the S3 bucket, its settings, its policy and its KMS key are marked `prevent_destroy`, so Terraform refuses any plan that deletes or replaces them, `terraform destroy` included. The protection lasts only while their blocks are in the file. Once a block is deleted, the next apply destroys what it describes.

To keep the resources and stop managing them with Terraform, she first runs `terraform state rm` on each one:

```bash
terraform state rm aws_kms_key.retention
terraform state rm aws_s3_bucket.retention
```

The bucket's settings and policy resources each need the same command.